**My task has only two steps, but one is a mountain of logs. Is delegation overkill?**

*I thought subagents in Claude Managed Agents were only for wide fan-out jobs.*

Fan-out is one trigger, and heavy reading is another. A multiagent session in Claude Managed Agents (beta), where a coordinator agent delegates to subagents, beats one long single-threaded loop when the work splits into independent pieces: several sources to research, many files or records to process, or anything shaped like "look into N things, then summarize". It is also the better design when a single piece would fill the agent's context with reading, which describes your logs. Give such an agent dynamic workflows too, with a `system` prompt line saying when to start a workflow run.